**Q: I'm pretty new to this. Could someone show me a complete curl command for reading a vault credential from the Claude API?**

Set three environment variables first: `VAULT_ID` for the vault that holds the credential, `CREDENTIAL_ID` for the credential itself, and `ANTHROPIC_API_KEY` for your API key. Then call the beta Retrieve a Credential endpoint:

```bash
curl https://api.anthropic.com/v1/vaults/$VAULT_ID/credentials/$CREDENTIAL_ID \
    -H 'anthropic-version: 2026-10-21' \
    -H 'anthropic-beta: managed-agents-2026-04-01' \
    -H "Authorization: Bearer $ANTHROPIC_API_KEY"
```

The two IDs go in the URL, and the API key travels as a bearer token in the `Authorization` header. A successful call answers with status 200 and a JSON `BetaManagedAgentsCredential` object. Sensitive fields are never included in that response.